Four follow-ups are open to a user who has just received a lead's contact card: saving the person to Apollo, adding them to a sequence, finding their colleagues, or finding similar people who hold the same title or seniority at other companies. Claude asks which one to take, so the choice belongs to the user. This question is the fifth and final step of enrich-lead, a skill in the partner-built Apollo plugin.